`emojiCompletionEnabled` is the Claude Code setting for disabling emoji shortcode autocomplete, a prompt input feature added in version 2.1.217 on July 21, 2026. A shortcode is an emoji name typed between colons. With the feature active, typing `:heart:` inserted ❤️, and a partial shortcode such as `:hea` brought up suggestions.